Judging by eye how well single-cell datasets were integrated takes a before-and-after comparison, with cells colored by batch in every panel. A PCA plot titled "Before (PCA)" shows the data prior to integration. Two UMAPs follow, titled "After scVI" and "After scANVI", and neighbors are recomputed for each with a different `use_rep`:

```python
sc.pp.neighbors(adata, use_rep="X_scVI")
sc.tl.umap(adata)

sc.pp.neighbors(adata, use_rep="X_scANVI")
sc.tl.umap(adata)
```

This three-panel figure is the visual assessment in `scrna_integration.md`, a reference of the scvi-tools skill in the bio-research plugin.